**Q: Did Anthropic's own staff use Claude in Chrome in the early days? For what kind of work?**

A: Yes. Anthropic reported in August 2025 that it had used early versions of Claude in Chrome internally and had seen appreciable improvements on several tasks: managing calendars, scheduling meetings, drafting email responses, handling routine expense reports and testing new website features. In the same announcement, Anthropic cautioned that some vulnerabilities remained to be fixed before it could make the extension generally available, pointing to prompt injection attacks, in which instructions hidden in websites, emails or documents trick an AI into harmful actions.